When the festival season ended, a food-truck collective removed Claude's path to its menu server in claude.ai. Spring arrives, the developer restarts the old containers, and he goes hunting for a restore button.

None exists. Removing a Claude Enterprise MCP tunnel archives it, and archiving is permanent. A tunnel client that still points at an archived tunnel logs `invalid credential`. The way forward is a new tunnel, created with the Helm setup or the Docker Compose setup, whichever matches the deployment.

The same message can have a cause that calls for a different response. If the organization's plan or compliance configuration rules out tunnels, the step is to contact the Anthropic account team. He should therefore identify the cause first, since `invalid credential` also covers a wrong tunnel ID, another tunnel's connect token and older research preview tunnels.